**What Anthropic receives and what stays with you**

A CA's public certificate is the only certificate material registered with Anthropic when the tunnel stack creates its own CA and server certificate inside your network. The private key stays in your environment throughout. Protecting private keys and replacing the server certificate ahead of its expiry are still your responsibilities. For MCP tunnels, a research preview feature of Claude Platform, this is how certificates are handled under programmatic access.